Suppose a Go service has read a report from disk into a byte slice and wants to ask Claude a question about it through the Claude API. The bytes are first base64-encoded into a string. The user message then gets two blocks, the document followed by the question as text. The Anthropic Go SDK struct that carries the encoded string into the document block is `anthropic.Base64PDFSourceParam`.

```go
encoded := base64.StdEncoding.EncodeToString(reportBytes)

msg := anthropic.NewUserMessage(
    anthropic.NewDocumentBlock(anthropic.Base64PDFSourceParam{Data: encoded}),
    anthropic.NewTextBlock("List the main findings of this report"),
)
```